An error about forced tool use can appear even in a step that only measures a request's size. If a pipeline counts tokens for a Claude Opus 5.6 request whose `tool_choice` has type `any` or `tool` (the types that compel a tool call), `count_tokens` answers with this 400:

```
tool_choice: type "tool" and "any" are not supported for this model.
```

The same request fails in Batches. Claude Opus 5.5, Sonnet 5.5 and 5.6, Fable 5.1 and 5.2, and Mythos 5.1 and 5.2 carry this Claude API restriction too.